Speed and dependence between reviews decide how to request multiple review agents. If the aim is a faster result, a request such as "Run pr-test-analyzer and comment-analyzer in parallel" has the test coverage agent and the comment accuracy agent work side by side. If one review should inform the next, a request such as "First review test coverage, then check code quality" runs them one after the other. Parallel and sequential requests are both described in the README of Anthropic's PR Review Toolkit plugin (`pr-review-toolkit`).